The operations lead at a five-person startup has a spreadsheet of job candidates that has become unwieldy, a product launch that needs a page, and a founder asking questions about live app data. She wonders whether one tool inside Claude covers all of it.

The Lovable plugin for Claude includes 13 skills, and several match her list. They cover launch pages, research and hiring trackers, and plain-language answers from an app's live database. Others provide a CRM filled with lookalike customers, a workspace security review, and root-cause fixes shipped live. The skills also turn an idea, a spreadsheet or a Claude Design into a working app, which suits her candidate sheet. According to the plugin's marketplace listing, every skill asks before spending credits and before publishing, so she would approve both steps herself.